When a path upload is refused in the Anthropic Python SDK's browser toolset (`browser_toolset_20260801`), three filesystem conditions are worth checking. The allowed directory may never have been created, in which case it gives no access at all. The requested file may not exist. Or the path may involve a symlink that is absolute or that points outside its root, whereas only relative links staying within the root qualify. These conditions govern the `upload_roots` directories passed to `BetaLocalFilePolicy`.